**Q: What does the privacy-legal profile in claude-for-legal store about contract positions and about the people involved?**

Two sections of the practice profile in the privacy-legal plugin (anthropics/claude-for-legal) cover those. The DPA playbook, where DPA means data processing agreement, holds positions on sub-processor notice, deletion, audit, liability, international transfers and standard contractual clauses (SCCs). It keeps those positions for both roles, as processor and as controller. The People section covers the data protection officer (DPO), the privacy team, the engineering liaison, outside counsel and the escalation chain. Both sections appear in the map that `/privacy-legal:customize` has Claude show, and either can be changed from there.